**Invite link expiration in Claude**

An invite link, the shared link that lets teammates join a Claude Team or Enterprise organization without individual email invitations, expires automatically 90 days after it is created. Once that happens, prospective members can't use it. Someone with the Admin role or above needs to regenerate the link, which produces a new one that can be shared in its place.